# Questions and answers: headers and per-request settings in Create a Message Batch

**Which headers does `POST /v1/messages/batches` list?**
The Create a Message Batch endpoint of the Message Batches API accepts three optional headers, each a string: `anthropic-version`, `anthropic-user-profile-id` and `anthropic-workspace-id`.

**When is `anthropic-user-profile-id` used?**
Send it when acting on behalf of a party other than your own organization. Its value is the user profile ID to which the requests in the batch are attributed.

**Does that header cover only some of the requests?**
No, it applies to every request in the batch. If one request has a `user_profile_id` body field that conflicts with the header, that individual request is errored.

**Is the inference region a header too?**
The region is set in the body. Each request's `params` object, which holds its Messages API parameters, may include `inference_geo` to name the geographic region for inference processing. A request that does not specify it falls back to the `default_inference_geo` of the workspace.

**Can a body parameter create the need for another header?**
Yes. The optional `speed` parameter in `params` selects the inference speed mode, either `"standard"` or `"fast"`, and `"fast"` turns on inference with high output tokens per second. For some models, a request with `speed` set to `"fast"` also requires the `fast-mode-2026-02-01` beta header. The requirement depends on the model, so confirm it for the model named in the request's `model` field before adding this line to `params`:

```json
"speed": "fast"
```